Oksana supervises a dozen interns. Several have learned to launch Claude Code with a flag that skips every confirmation, and others have added generous allow rules to their own project files.

Two keys in a Claude apps gateway managed policy, set in `gateway.yaml`, address these habits. `permissions.disableBypassPermissionsMode: disable` blocks `bypassPermissions`, the mode that skips permission prompts, and it blocks the `--dangerously-skip-permissions` flag too. `allowManagedPermissionRulesOnly: true` limits which permission rules from developers' user and project settings apply.

```yaml
managed:
  policies:
    - match: { groups: [interns] }
      cli:
        permissions:
          disableBypassPermissionsMode: disable
        allowManagedPermissionRulesOnly: true
```

The placement differs: the first key is nested under `permissions`, while the second sits at the top level of the `cli` or `code` block. The Claude Code CLI enforces both keys, and the gateway does not check them itself.